**Which entry goes in `tools` if I want Claude to find my tools by pattern matching, and whose regex dialect is it?**

Add the regex variant of the Claude API's tool search tool, which works on Claude 4.5 and later models:

```json
{
  "type": "tool_search_tool_regex_20251119",
  "name": "tool_search_tool_regex"
}
```

The dialect is Python's. On those models, Claude writes a pattern for `re.search()` and places it in the `pattern` field of its search input, for example `{"pattern": "weather"}`. Matching ignores case, and a pattern can't be longer than 200 characters. This variant doesn't take natural language queries. If that is the style of search you want, the BM25 variant, `tool_search_tool_bm25_20251119`, is the one that accepts them.